**Whose access is behind this dashboard?**

Colleagues of Hannah, a sales operations analyst, open a dashboard she built as a Claude artifact and see data pulled through her connector. Their administrator, Raj, wants to know when arrangements like this begin.

Raj looks in the Compliance API activity feed for `claude_artifact_connector_share_created`. It records that a member turned on Live sharing for one of their connectors (an MCP server) on an artifact.

```
GET /v1/compliance/activities?activity_types[]=claude_artifact_connector_share_created
```

The activity marks the start of a specific arrangement. The connector calls that the member approved run with that member's access when other people view the artifact, as far as the organization's sharing settings allow. Results of those calls can be saved in the artifact.